**I have a `sesn_` ID, yet the Sessions list doesn't show it**

*My script printed an ID, so the session exists. I opened our self-hosted Claude Managed Agents console in a browser and can't find it. Wrong page?*

**Sessions** is the right page, and normally you'd select the session there to watch it. The likely cause is how the session was started. One that was created with the server API key appears only to administrators, so it stays hidden if you aren't one.

You can follow it from your terminal instead. In the shell where `ANTHROPIC_BASE_URL` and `ANTHROPIC_API_KEY` point at the server, pass your session's ID to the `ant` CLI:

```bash
ant beta:sessions connect sesn_011CZkZAtmR3yMPDzynEDxu7
```

That command also shows the session's status, as the console does.